A wine importer's developer runs the same tasting-note prompt against several models on the Claude API to compare them. The results sheet shows two kinds of failure, and she assumes there are two separate bugs.

One cause can explain both. Covered Models require 30-day data retention unless the organization qualifies to use them with zero data retention, and the API rejects a request whose retention configuration falls short. The status code depends on the model:

* **400 `invalid_request_error`:** Claude Fable 5, Claude Fable 5.1, Claude Fable 5.2 and Claude Opus 5.6
* **404 `not_found_error`:** Claude Mythos 5, Claude Mythos 5.1 and Claude Mythos 5.2

The 404 rows need extra care, because that status can also mean the organization has no access to the model. She should ask her account team to confirm access before turning on retention.